**What does Deepgram actually make, and how is Claude involved?**

Deepgram is a North American software startup that builds speech models, the kind that let software hear and talk. Its products are real-time speech-to-text, text-to-speech, and a Voice Agent API that has Claude built in.

Claude also sits behind the scenes. Anthropic's customer case study reports that Deepgram rebuilt its own engineering on Claude from end to end. The company had concluded that it could either rebuild as an agentic company or get out-shipped, and it gave the rebuild the name DG2. So Claude appears at Deepgram in two places: inside a product that customers use, and in the way the company's engineers do their work.